Lena built a helper that lets Claude query her lab group's sample records. Only she and two colleagues run it today, but other labs have asked to install it, and some want clickable panels inside Claude desktop.

The `build-mcp-server` skill in Anthropic's mcp-server-dev plugin treats audience as a deciding question for a Model Context Protocol (MCP) server. For just the developer or their team on their own machines, local stdio, a script launched on the user's computer, is acceptable and the easiest to prototype. Once anyone can install it, remote HTTP is strongly preferred. MCPB, which packages a local server with its runtime, is the alternative if the server must be local. For Claude desktop users who want UI widgets, the answer is an MCP app, either remote or MCPB. Lena's current setup suits three people, and wider release points her to remote HTTP.